**How Claude participates** is a setting on the Claude Tag Configure page, the claude.ai page that belongs to a single Slack channel. It controls whether Claude replies in that channel without being @-mentioned. You open the page through the **Configure** link in the footer of any Claude reply in the channel, or by sending `@Claude !configure` there and following the link that Claude posts.